**The grader pilot**

A grader pilot is a trial run of an eval's grader, the check or judge that scores each output, on a handful of cases such as five. For a Claude-powered app, the grades are shown alongside the outputs that earned them. The pilot comes before the grader is trusted, because a rubric that looks sensible in the abstract can turn out to reward the wrong thing.